What can be adjusted once Claude's beta tool runner is already looping through tool calls? Raising or lowering the cap on output tokens is allowed. If your SDK supports it, you may also add messages, redo a turn, or rewrite a tool's result, provided that result hasn't yet gone to Claude for the first time. When the goal is a shorter history, the tool for the job is compaction of the conversation, and edits to earlier, already sent content should be avoided.